The `anthropic-beta` header on a Claude API request that marks a user profile as eligible for zero data retention (ZDR) must contain `platform-efs-attestation-2026-11-05` and must not contain any beta whose name starts with `user-profiles-`. In the SDK and the CLI, use the beta method and pass the beta yourself. This Python example does so; replace both IDs with your own:

```python
client = anthropic.Anthropic()

profile = client.beta.user_profiles.update(
    "uprof_011CZkZCu8hGbp5mYRQgUmz9",
    policy_attestations={
        "efs_edc_20261119": {
            "type": "list",
            "eligibility_list_id": "elst_011CZkZEw1jJdr7oATSiWoB2",
        },
    },
    betas=["platform-efs-attestation-2026-11-05"],
)
```